# Four Misreadings of Zero Data Retention and Claude's Web Fetch Tool

The web fetch tool lets Claude retrieve webpages and PDFs from specific URLs. It is eligible for Zero Data Retention (ZDR), but that statement carries conditions that are easy to lose.

**"Eligibility covers every model."** Restrictions apply to Covered Models.

**"Every tool version is treated alike."** From `web_fetch_20260209` onward, the tool uses dynamic filtering, in which Claude writes and runs code that keeps the relevant parts of fetched content and discards the rest before anything reaches the context window. The feature lowers token consumption and is available with Claude 4.6 and later models and Claude Mythos Preview. It is also the reason these versions are not eligible for Legacy ZDR or EFS ZDR by default.

**"Avoiding dynamic filtering means using the oldest version."** Filtering can be switched off on a newer version by setting `allowed_callers` on the tool definition:

```json
{
  "type": "web_fetch_20260318",
  "name": "web_fetch",
  "allowed_callers": ["direct"]
}
```

With this setting, dynamic filtering is off, and fetched content is no longer trimmed by code before it enters context.

**"ZDR eligibility means nobody keeps a record of the fetch."** A fetch involves a third party, the website. Its publisher might retain request data, such as the URLs fetched and request metadata, according to its own policies. The fetched content itself is returned in the API response, so the calling application receives it as well.